Four entries capture the tax and cost side of a rebalance: the transaction costs, the estimated short-term and long-term realized gains or losses, whether a wash sale check covered the household's accounts (yes or no, with notes), and whether tax-advantaged accounts were rebalanced first, answered either "yes" or "the household has none". In Anthropic's Claude for Financial Advisors plugin, these entries appear under Tax & Cost Considerations in the Rebalance Rationale Memo template.